**Finding out which background task was stopped**

After Claude halts a background task in a Python Agent SDK session, an application may want to log what ended. The tool's result answers four questions. The task's identity is in `task_id`, its kind is in `task_type`, what it was running is in `command` (a command or description, typed `str | None`), and the status of the operation is in `message`. All four belong to the output of the `TaskStop` tool.

```python
{
    "task_id": str,  # which task
    "task_type": str,  # what kind of task
    "command": str | None,  # its command or description
    "message": str,  # status message
}
```